**Q: I remember computer use being beta-only and browser use not existing. What's the state now, and can a Managed Agents agent use either?**

Computer use has a stable version, `computer_toolset_20260801`, which needs no beta header. It succeeds the beta `computer_20251124` and `computer_20250124`, which are available on the models listed for them. Browser use exists too, and `browser_toolset_20260801` is its first version.

Both are client toolsets: one `tools` entry declares a fixed set of member tools, and your application runs every call. They are Messages API tools and aren't currently available as agent tools in Claude Managed Agents. That product provides its own built-in agent toolset, MCP toolsets and custom tools, so a project built on these two toolsets belongs on the Messages API.